A consultant uses Claude in Google Sheets with her own Max subscription and is about to join a firm on a Team plan. She is curious what leaves her spreadsheet and which agreement covers it.

Claude for Google Workspace (beta) sends content from the open file, her messages, and any attached files to Claude to generate a response. On Pro, Max, and Ultra plans, the Consumer Terms and Privacy Policy govern this. On Team and Enterprise plans, the organization's Commercial Terms and Data Processing Addendum govern it, so those apply when she works under the firm's plan. Anthropic does not use this content to train its models. Its use of data received from Google Workspace APIs adheres to the Google API Services User Data Policy, including the Limited Use requirements.